**Ambiguous names with `claude --resume <name>` and `/resume <name>`**

The two Claude Code commands for resuming a session by name behave alike on an exact match but differ when the name is ambiguous. `claude --resume <name>`, run from the shell, opens the session picker (the interactive list of saved sessions) with the name already filled in as a search term. `/resume <name>`, run inside a session, reports an error. To reach the picker after that error, run `/resume` with no argument.